**An approval left pending over lunch**

A tool call sits waiting for a person on your side to confirm it. If nothing else runs and the session has gone idle, that wait adds no runtime cost. If the agent is instead waiting on one of its scripts or on a server-run call, with the session still `running`, the time does count. This is how session runtime accrues in Claude Managed Agents (beta) sessions with async tools, the setting that lets an agent continue while its calls run.